While a Slack guest is in a channel, Claude Tag can answer, stay silent, or answer using just the Bundles attached directly to that channel. The choice affects all members, not only the guest. In claude.ai the options are **Full access**, **Restrict** and **Channel only**, matching `{"type": "allow"}`, `{"type": "restrict"}` and `{"type": "channel_only"}`. The third may be unavailable to an organization, and setting it then gives a `400`. The Claude Tag API, in beta for Claude Enterprise, stores the choice in `guest_policy`.